**Reporting a rename that cannot proceed**

Claude asks to rename `/memories/draft.txt` to `/memories/final.txt`, but the destination is already there. The handler must not overwrite it and sends back a message flagged as a failure, tied to the call's ID:

```json
{
  "type": "tool_result",
  "tool_use_id": "toolu_01C4D5E6F7G8H9I0J1K2L3M4",
  "content": "Error: The destination /memories/final.txt already exists",
  "is_error": true
}
```

Message text in `content` plus `"is_error": true` is the way errors reach Claude from the Claude API's memory tool, and developers who have implemented the text editor tool will find the approach similar.